**Q: Can I run AgentMail from a terminal?**

Yes, through the official AgentMail CLI (command-line interface). The AgentMail plugin in the Claude marketplace includes a component called `agentmail-cli` that operates AgentMail, the service giving an agent its own email address, from a shell using that CLI. It is intended for cases where the user wants commands: listing or creating inboxes, reading or searching mail, sending or replying to messages, or managing drafts. If you want a shell command to search an agent's mail or create a new inbox, `agentmail-cli` is the matching component.